# A Conversation About a Half-Paused Session

Two engineers are looking at a multiagent session in Claude Managed Agents (beta). A coordinator and three researcher subagents each run in their own thread, and the session has a budget, which is a cap on its spending.

**Ines:** One researcher went idle, but another still shows as running. If we hit the budget, shouldn't everything stop together?

**Tomas:** Threads pause independently as the cap is reached. The running one may be finishing a request that was already in flight.

**Ines:** How do I know the idle one paused for money? It might only be waiting.

**Tomas:** The event name won't tell you. `session.thread_status_idle` covers both a thread awaiting input and a thread paused at the shared budget. Read its `stop_reason`: `budget_reached` is the budget case. You already parse `session.status_idle.stop_reason`, and this field has the same shape.

**Ines:** Next time I'd give the hungriest researcher a smaller allowance.

**Tomas:** You can't. There are no per-thread caps, only the one session budget that all threads draw on.

**Ines:** Our coordinator and researchers use different models. Which rate is charged against the cap?

**Tomas:** Each thread's consumption is priced at the model that served that thread. The coordinator's model doesn't set the rate for its workers.

**Ines:** Suppose one thread is waiting on `requires_action` while another has paused on the budget. Which counts for the session?

**Tomas:** At the session level, the thread waiting on `requires_action` outranks the cap. To see which threads paused with `budget_reached`, check the `stop_reason` on each thread's own idle event.